**Our Claude Enterprise MCP tunnel and its CA certificate were set up months before we activated a customer-managed encryption key. Did the key pick them up retroactively?**

The coverage depends on timing. With customer-managed encryption keys, your key encrypts two kinds of MCP tunnel data: tunnel names and certificate authority (CA) certificates, which are the certificates Anthropic uses to verify your proxy's server certificate. It covers only the ones you add while the key is active. A tunnel name or CA certificate added before activation doesn't meet that condition, so don't count it as encrypted with your key. A tunnel name or CA certificate that you add today, with the key active, does qualify. Token names, certificate fingerprints, and connector URLs are a separate group that Anthropic's key encrypts.